A general counsel learns late in the afternoon that a former supplier is threatening to sue. She wants a quick write-up, and she wants anyone who opens it later to see at once what it concerns, when it was written and how serious it looked. Anthropic's legal plugin, in the knowledge-work-plugins repository, has a `/brief` skill with a mode for developing situations. She runs `/brief incident` followed by a description of the threat, and the report template opens like this:

```
## Incident Brief: [Topic]
**Prepared**: [timestamp]
**Classification**: [severity assessment if determinable]
```

The heading carries the topic and the "Prepared" line carries a timestamp. The "Classification" line gives a severity assessment only if one can be determined. The skill does not provide legal advice, and its briefings should be reviewed by qualified legal professionals before anyone relies on them.